After every race, a running club's organizer wants a chart of finish times by age group. The developer's current method pastes thousands of result rows into the prompt and gets back a text description, with no picture to post.

Pairing the Claude Files API with the code execution tool covers both directions. Inputs such as datasets and documents are uploaded first, so the results file receives a `file_id` and is sent to the tool in a `container_upload` content block. Outputs such as charts can then be downloaded through the Files API.

Downloading has a firm limit. Only files created by skills or by the code execution tool can be downloaded; a file you uploaded has `downloadable` set to `false`. The finish-time chart can be fetched and posted, while the raw results file cannot be pulled back, so the club keeps its own copy of the original.